Priya, a graduate student, is letting her Claude Pro subscription lapse over the summer. She figures her bank connections will vanish along with it.

They won't. Her banks are linked through Personal Finance, Claude's US-only beta for Pro, Max, and Ultra plans. Once a paid plan ends, she can't open Personal Finance and Claude can't read her accounts in chats, yet the banks stay linked until she unlinks them.

Her choice depends on her plans. If she doesn't intend to come back, she should unlink her banks before the plan ends, while the page still opens; unlinking the last one deletes the dashboard permanently. If she will subscribe again in the fall, she can leave things alone. Her banks and dashboard will be as she left them, although a bank may ask her to sign in again.